Some outbound connections of a self-hosted Claude Managed Agents server exist only because you set them up. Configuring single sign-on adds the identity providers that you list. Setting up a collector for OpenTelemetry adds that collector. Using a secret manager or a key management service adds that service, plus whichever services issue the server's credential for it. The same holds for any further service that you tell the server to call.